**If Anthropic hosts our Claude Desktop settings in the Enterprise Admin Console, doesn't that mean our prompts go through Anthropic too?**

They don't. Claude Desktop keeps two separate connections in an Enterprise Admin Console deployment. First, a user signs in with their work account, and the app downloads the settings that apply to that user from the console, which Anthropic hosts. Second, the app sends every model request to your organization's inference provider, which returns the responses. Prompts, responses, and files go to that provider. Anthropic holds your organization's user list and the settings that your administrators save. Usage analytics reports go to `api.anthropic.com`.